Pasting a pull request URL from another repository into Claude Code doesn't fetch from that repository, because the URL's host and repository are disregarded. What decides the ref is where `origin` lives: `merge-requests/<number>/head` is used when `origin` is on gitlab.com, and `pull/<number>/head` when it's on github.com. This is how the `--worktree` flag resolves a pull request or merge request reference while creating a git worktree for the session.